"Want me to start the impact assessment now?" opens the offer that must follow every CONDITIONAL classification of an AI use case. Accepting it needs no separate command: the `aia-generation` skill is loaded within the ongoing conversation and receives the use case description and governance tier from the triage. A refusal or silence leaves the triage standing alone, with `/ai-governance-legal:aia-generation [use case]` available whenever the user wants the assessment. Claude is given this handoff by the use-case-triage skill of the ai-governance-legal plugin in anthropics/claude-for-legal.